**I had our lab's cluster hooked up in the old Claude Science app. I assume the connection carries over when I move my projects to Claude?**

It doesn't. Each machine you used with the standalone Claude Science app has to be connected again in Claude Science (beta) in Claude. A server or cluster qualifies if it runs Linux, including Windows Subsystem for Linux (WSL), or if it is an Apple silicon Mac.

There are two ways to reconnect. Remote control, the recommended one, is set up by running one command on the machine. SSH is the other, so if you used SSH in the standalone app you can keep doing so. On Team and Enterprise plans, SSH is on by default and an admin must turn on remote control, and these options aren't available to every organization yet. HIPAA organizations can't use remote control.